An operations manager has a list of possible reasons for a defect, ranked by evidence, and one technician free tomorrow morning. He needs to know which single check to assign.

The root-cause-capa skill in Anthropic's Claude for Manufacturing plugin answers that with one required line placed after its ranking of candidate causes. The line begins "Cheapest discriminating test:" and names the single test, across all candidates, that settles the most for the least effort. It also states which candidates that test separates.

This line covers the whole list. It comes in addition to the Confirm test and the Kill test that each candidate already carries on separate lines. The skill says of it: "That line is what turns a ranked list into tomorrow morning's plan."